**Does the platform need access to the whole customer-held EFS bucket?**

No. When an end customer holds the S3 bucket and KMS key for Enterprise Frontier Safeguards (EFS) on Amazon Bedrock, the platform's AWS role needs enough access to save the bucket on the customer's project, and the S3 part is confined to one path. The customer allows `s3:GetObject` and `s3:PutObject` on `amazon-bedrock-retention-storage-validation/*` alone. For the key, the customer allows the role `kms:GenerateDataKey` and `kms:Decrypt`.